**Where do monday agents work, and who controls them?**

The monday agents work inside projects, boards, docs and meetings, using the owners and deadlines of those items as context. On control, Anthropic says they help PMO (project management office), IT, marketing, finance and operations teams control what AI can access, approve and spend. They are listed on Claude Marketplace, Anthropic's catalog of partner tools and services, and were part of the productivity additions announced on November 4, 2026.